Someone who is not a lawyer and has not yet taken a draft board consent to an attorney is given five things to bring along. The first is the action itself, stated as the resolution. Next come the findings on state-law notice, signature threshold and any flagged conflicts, followed by the open questions flagged for attorney verification. The last two are what could go wrong and what to ask. This attorney brief comes from the Step 4.5 gate of the `/written-consent` skill in Anthropic's claude-for-legal corporate-legal plugin.